**Decision guide: Genie, UC functions or AI Search in Claude**

Claude can draw on three Databricks servers, each added as its own connector. The cases below come from an example private equity firm, and the function names are that firm's own.

**You need figures from tables: Genie**, which translates plain English into SQL. In a new deal valuation, Claude might use it to pull market comparables for similar-sized companies in the target's sector. In a covenant breach assessment, it might find indebted portfolio companies (focusing on leverage >4x) and later check historical financials for worsening working capital trends.

**You need a calculation done the same way each time: Unity Catalog (UC) functions**, custom Python or SQL functions that your organization creates. For the deal, `estimate_debt_capacity()` models leverage scenarios and stress-tests covenant compliance. For the breach assessment, `calculate_normalized_ebitda()` sets a baseline and `estimate_debt_capacity()` runs with 15%, 20% and 25% declines for each company. Because custom functions provide consistent calculations, consider adding them for standardized metrics.

**You need documents matched by meaning: AI Search**, formerly Vector Search. For the deal, Claude might search the due diligence index for value creation playbooks and precedent transactions. For pattern matching, phrase the request with "find similar" language, as in "Find feedback that mentions issues like this complaint."

**The question spans components: combine them.** Asked which portfolio companies are ready for exit, Claude might use Genie and UC functions together. It might then summarize the exit-ready companies with IRR (internal rate of return), MOIC (money-on-invested-capital) and valuation ranges based on current market multiples.